GMV and NMV are the first two terms in the Business Terminology glossary of the `data-context-extractor` example skill, from the `data` plugin in anthropics/knowledge-work-plugins. For the fictional company ShopCo, GMV (Gross Merchandise Value) is total order value before returns and discounts, and the glossary says to use it for top-line reporting. NMV (Net Merchandise Value) is GMV minus returns and discounts, and it is the figure to use for actual revenue.